**Finding which granular scope a Zoom endpoint needs**

A developer who wants to know which granular OAuth scope a given Zoom API call requires can look it up in an endpoint-to-scope table. Zoom publishes this information at https://developers.zoom.us/docs/integrations/oauth-scopes-granular/, and the partner-built Zoom plugin for Claude carries a reference that cites that page. The plugin sits in Anthropic's knowledge-work-plugins repository on GitHub under `partner-built/zoom-plugin`, and the mapping is kept with its OAuth skill in `skills/oauth/references/granular-scopes.md`.